**We're rewriting our Go approval service for Claude Managed Agents and want it solid this time. What's the dependable way to confirm subagent tool calls?**

Drive confirmations from the tool call events themselves. Read the primary stream (the session-level event stream), and when a call's own event arrives with `evaluated_permission` equal to `ask`, answer that call with a `user.tool_confirmation`. The Go and C# SDKs name the field `EvaluatedPermission`, while Java and PHP use `evaluatedPermission`.

The alternative, confirming the IDs listed in a `session.thread_status_idle` event's `stop_reason.event_ids`, has a timing risk. That idle event can reach you before the calls it lists, and confirming a call whose event hasn't arrived yet can return a 400 error. Waiting for the call's own event avoids that. Managed Agents is in beta.